Each entry bundle served by the Compliance API for the Access Transparency transparency log (beta) is an `application/octet-stream` body of consecutive leaf entries, where a leaf is one event's record in the log. A big-endian `uint16` in front of every entry gives that entry's length, the framing that the C2SP tlog-tiles specification defines. Bundles behave like hash tiles, the log's blocks of SHA-256 hashes, in four respects: addressing, the partial form, caching, and errors are identical.